Triaging and fixing a Kubernetes container that was killed for running out of memory is the subject of one piece of example SRE (site reliability engineering) data in the Claude Managed Agents cookbooks. The document moves from symptoms, such as exit code 137, through a check of the deployment manifest's memory limit, to a correction by pull request. Its heading reads "Runbook: OOMKilled / OutOfMemoryError". Anthropic keeps this sample runbook in the claude-cookbooks GitHub repository at the following path:

```
managed_agents/example_data/sre/runbooks/oom.md
```